**Never written to durable storage, still not ZDR eligible**

It would be easy to assume that data which stays in memory, is encrypted under a server-managed key, and never reaches durable storage qualifies for zero data retention (ZDR). For conversations that the Claude API holds between turns, all three storage properties are true and the status is nonetheless "not eligible." The feature in question is message threads (beta, the `thread` parameter on the Messages API). Other ZDR eligible features remain usable as before when threads are in use.